# Organization users in the Anthropic Go SDK (beta)

The Anthropic Go SDK (`anthropic-sdk-go`) exposes an organization's users through the beta service `client.Beta.Organization.Users`. Five methods belong to it, and every one of them sends its request to a path that begins with `/v1/organizations/users`.

| Method | Request | Value returned with `error` |
|---|---|---|
| `Get` | GET /v1/organizations/users/{user_id} | `*anthropic.BetaOrganizationUser` |
| `Update` | POST /v1/organizations/users/{user_id} | `*anthropic.BetaOrganizationUser` |
| `List` | GET /v1/organizations/users | `*pagination.Page[anthropic.BetaOrganizationUser]` |
| `Remove` | DELETE /v1/organizations/users/{user_id} | `*anthropic.BetaOrganizationUserRemoveResponse` |
| `SignOut` | POST /v1/organizations/users/{user_id}/sign_out | `*anthropic.BetaOrganizationUser` |

There is no `New` method on this service, so a program cannot create a user through it.

The signatures fall into three shapes. `Get` and `Remove` need only a `context.Context` and the `userID` string, with no params struct (the typed value that other methods accept as their last argument). `Update` and `SignOut` take the context, the `userID` and a struct of their own, `anthropic.BetaOrganizationUserUpdateParams` or `anthropic.BetaOrganizationUserSignOutParams`. `List` addresses the whole collection, so it takes the context and an `anthropic.BetaOrganizationUserListParams` but no ID.

```go
user, err := client.Beta.Organization.Users.Get(ctx, userID)

var upd anthropic.BetaOrganizationUserUpdateParams
updated, err := client.Beta.Organization.Users.Update(ctx, userID, upd)

var out anthropic.BetaOrganizationUserSignOutParams
signedOut, err := client.Beta.Organization.Users.SignOut(ctx, userID, out)

removed, err := client.Beta.Organization.Users.Remove(ctx, userID)
```

In this code `user`, `updated` and `signedOut` all have the type `*anthropic.BetaOrganizationUser`, while `removed` holds the separate remove response. Updates travel as POST requests to the same path that `Get` reads.